**Our badge reads "Custom tier," so we have no spend cap, right?**

*I know Start, Build, and Scale come with monthly caps. Our Claude Console labels us Custom, so I told my manager we're past all that. We use Claude Models on Google Cloud (Anthropic managed).*

You can't conclude that from the badge. On this offering, the **Rate limits** page shows **Custom tier** for every organization, whichever usage tier it's really on. You could be on Start, Build, or Scale and see exactly the same label.

For the cap question, go to `platform.claude.com/spending/spend-limits` in the Claude Console. Until someone sets a **Monthly spend limit**, that field displays your tier's cap, or **No limit set** if your tier doesn't have one.